An application that needs Claude to stop requesting multiple tools in a single turn has to check which API it runs on. Under Managed Agents (beta for this feature), parallel tool use is always on and cannot be disabled. Requests sent through the Messages API get parallel calls by default but can opt out. The opt-out is a field nested in `tool_choice`, named `disable_parallel_tool_use` and set to `true`. A Python SDK request to Claude Opus 5 (`claude-opus-5`), which supports forced tool use, can pair it with the `any` type for exactly one call:

```python
tool_choice={"type": "any", "disable_parallel_tool_use": True},
```

Models without forced tool use return a 400 error for `any`.